A marketing analyst calls the help desk because Claude on his new laptop opens fine but shows none of his campaign projects or past chats. An administrator copied his Claude folders from the old laptop that morning. The help desk agent wants something she can check over the phone.

The analyst uses Claude Desktop on third-party (3P), and his company configures its devices through the Enterprise Admin Console. On such devices, the app itself offers the check. The agent asks him to look at the account menu at the bottom of the sidebar and read out the organization name. It should be the same organization as on the old device.

A different name is something to fix when chats, tasks, Code sessions, or projects are missing after a copy. The administrator first looks for a managed profile that keeps the device off the admin console.